Two days before a leadership meeting, a revenue operations analyst is asked which customers might leave in the next few months and what the team should do. She also owes her director written summaries for several quarterly client reviews, and last week's exported spreadsheets are already stale.

Both requests fall within what the Cora plugin offers in Claude. Cora's Claude Marketplace listing says users can ask which accounts are at risk this quarter and what to do about them, so the question covers both the list and the response. The listing also names four things users can generate: QBR (quarterly business review) summaries, prep docs, account briefs and dashboards. These are built from live data, which removes her reliance on the old exports. With Cora connected, she asks the risk question in Claude and then requests the QBR summaries she needs.